**Decision guide: finding the right Zoom Virtual Agent endpoint with the Zoom plugin**

The partner-built Zoom plugin for Claude, in the GitHub repository anthropics/knowledge-work-plugins, offers two places to look within its rest-api skill.

*Do you need a path name or a pattern?* For endpoint discovery and inventory, open `skills/rest-api/references/virtual-agent.md`. That file mirrors the official Zoom API Hub OpenAPI document, and its methods and paths are generated from the document's `paths` object. For orchestration patterns, go to the skill's `examples/` folder, but do not rely on it as the canonical source of path names.

*Are you acting on one knowledge base article?* The path is `/km/kbs/{kbId}/articles/{articleId}`, and the method sets the action:

- To read the article, send GET (`GetArticle`).
- To update it, send PUT (`UpdateArticle`).
- To remove it, send DELETE (`DeleteArticle`).

*Are you retrieving report data on ZVA (Zoom Virtual Agent) activity?* Choose by the data you want:

- For engagements, call `GET /virtual_agent/report/engagements` (`GetZVAEngagements`).
- For query details, call `GET /virtual_agent/report/engagements/query_details` (`GetZVAQueryDetails`).
- For variable details, call `GET /virtual_agent/report/engagements/variables` (`GetZVAengagementvariabledetails`).
- For surveys, call `GET /virtual_agent/report/surveys` (`GetZVASurveys`).
- For transcripts, call `GET /virtual_agent/report/transcripts` (`GetZVATranscripts`).

The names in parentheses are operation IDs. Query details and variable details are nested under `engagements`, whereas surveys and transcripts are not.